**Can a key from a self-hosted secrets store be used?**

For years, the developer of a greenhouse-monitoring service has kept encryption keys in a small secrets server she runs herself. She would like one of her own keys to protect what Claude Platform stores for her plant-care assistant, and she asks where to upload it.

Customer-managed encryption keys (CMEK) cover this goal, but the key has to live in a cloud key management service (KMS): AWS KMS, Google Cloud KMS, or Azure Key Vault. Nothing is uploaded to Anthropic. The key never leaves the KMS, and Anthropic asks the KMS to wrap or unwrap the data keys that encrypt stored data.

Her next step is to pick one of the three services and create the key there. The cloud provider might charge for the key, so that provider's pricing belongs in her cost estimate.